**Giving Claude Cowork the org data behind survey breakdowns**

Breaking survey themes down by org, tenure, and manager requires headcount and team structure, and Claude Cowork can pull that data through the Gusto connector. Responses that employees posted in a survey channel could otherwise be missed, so an optional Slack connector lets Claude read them. Google Drive is the third suggested connector for this HR workflow. Each tool needs its own connector, added by the user, who stays in charge of permissions and access.